**Can Claude help with research where the inputs are spread over lots of different documents?**

A Claude project works well as a research support workspace. Projects are dedicated workspaces in Claude, each with a knowledge base: a set of uploaded documents that Claude references across all chats in that project. Gather your competitive reviews, user research data and customer feedback there, so the material sits in one central place. From any chat in the project, Claude can then help you synthesize those sources, draft reports, and keep your recommendations consistent with one another. Research of this kind is ongoing work with reference materials you return to repeatedly, which is the situation projects are meant for.